**How do I write an Agent Skill for work that has no single right method?**

*My task is all judgment calls, and I can't turn it into a script.*

You don't have to. When multiple approaches are valid, decisions depend on context, or heuristics guide the work, use high freedom: text-based instructions that set a general direction and trust Claude to find the best route. Code review is a good model, and four lines can cover it:

```markdown
## Code review process

1. Analyze the code structure and organization
2. Check for potential bugs or edge cases
3. Suggest improvements for readability and maintainability
4. Verify adherence to project conventions
```

Each step names an area to examine without dictating how. Scripts belong to other situations, such as fragile operations that must follow a specific sequence.